A lawyer comparing the narrative draft for her brief with the full timeline notices that an email exchange with company counsel, ranked as important, has dropped out. She wants to know why and how to bring it back.

The statement-of-facts variant of the chronology skill in Anthropic's claude-for-legal litigation-legal plugin applies a privilege filter. When `privilege_posture == B-mixed`, the posture under which each entry gets its own privilege flag, 🔒-flagged and 🔒-review entries are excluded by default. Flagged means confidently or likely privileged, or uncertain; review means the skill could not make the call at all. The variant is intended for eventual external use, such as briefs or disclosures, and these entries don't belong there until counsel confirms privilege status.

To include them anyway, she must give an explicit `--include-flagged` acknowledgment. The skill tells Claude to capture that acknowledgment in the output header as a permanent record.